A webhook-triggered worker is a self-hosted Claude Managed Agents worker (beta) that wakes on an event and then starts polling, instead of polling the queue continuously. Setting one up takes three steps. In the Claude Console, define a webhook endpoint that listens for `session.status_run_started`. On the host that will run the handler, export the webhook signing key. Finally, write the handler, which starts the worker whenever that event fires. The Python, TypeScript, and Go SDKs support this pattern, while the `ant` CLI does not, and Anthropic must be able to reach the endpoint.